An administrator at a library-software vendor recorded a security control as failed. The developer sees that event in the log, finds no sign-off in today's results, and assumes data was lost.

In the Compliance API's Security posture check, this is Expected. A newest `attested`, `changed`, or `renewed` activity as Failed (`control_failed`) goes with a `null` `attestation` when `status` is `failed`, any status that the automatic check gives, or `not_attested` from the end date (`review_date`, in UTC) on. The job acts once when `status` leaves `failed` from that date on.

The reverse is a Look into. `status` `failed` with a `null` `current_value`, and no newest activity valued `control_failed`, means the store lacks a Failed attestation. The placeholder rules apply: read the Activity Feed again, and store and flag a stand-in record only if nothing arrives within 15 days (on the first run, store it at once, unreviewed). Act once when `status` leaves `failed`.